**Rollback on Failure (Claude Code slash command pattern)**

"Rollback on Failure" is an error handling pattern in advanced-workflows.md, a reference file of the command-development skill in the plugin-dev plugin (anthropics/claude-plugins-official). The slash command first records the previous version, then deploys. When the deploy exits with a non-zero status, it reports the failure, runs a rollback script and directs the user to the logs. The `` !`...` `` syntax executes bash from inside a command. The three script names are example placeholders.

```markdown
Previous version: !`current-version.sh`

!`deploy.sh`

if [ $? -ne 0 ]; then
  DEPLOYMENT FAILED

  Initiating automatic rollback...
  !`rollback.sh`

  Rolled back to previous version.
  Check logs for failure details.
fi
```